A data scientist asks Claude to run a script that posts a test request to the team's inference gateway. The command fails from Claude's shell, even though chatting through that same gateway works. In Claude Desktop on third-party (3P), the egress allowlist `allowedEgressHosts` governs more than the Web Fetch tool. It also covers other network activity in the sandbox, such as `curl` or `pip install` from the agent's shell.

When a shell command or a Claude Code HTTP hook calls your gateway, inference provider, OTLP collector, or `api.anthropic.com`, that host has to be in the list. His administrator adds it by name:

```json
["gateway.example.corp"]
```

On a Claude apps gateway, and before Claude Desktop 19.28495.0, the key goes by its earlier name, `coworkEgressAllowedHosts`. The corporate firewall is a separate layer and must allow the host too.